**Why a Claude Enterprise member is back minutes after you ended their sessions**

An administrator ends a member's sessions, and shortly afterward the same person is using Claude again. That is expected behavior. The action terminates what exists at that point, namely the member's sign-in sessions, their trusted devices, and their OAuth tokens for the organization. It leaves membership in place, so an immediate new sign-in is possible. In the Admin API for Claude Enterprise, this beta feature is known as signing a member out everywhere.